A principal investigator, Dr. Okafor, wants her lab to work through AI training together at group meetings and needs an outline so she can assign one theme per meeting.

AI Fluency for Scientists (beta) on Claude Academy divides its 40 lessons into six sections, in this order:

1. Lay the groundwork
2. Give AI the context and goals it needs
3. Build good habits for working with AI
4. Learn to work agentically
5. Find the edge of Claude's evolving capabilities
6. Set benchmarks for the progress that matters to you

The sequence starts with planning how to collaborate with an AI and ends with a personal benchmark for judging new models. With six sections and about 3 hours of material in total, Dr. Okafor could give each section its own meeting.